**`gcloud auth application-default print-access-token` for telemetry updates**

The command `gcloud auth application-default print-access-token` prints an access token from Application Default Credentials. The Google Cloud (Anthropic managed) curl example for Update a Telemetry Destination runs it inline and sends the output as a bearer token in the `Authorization` header:

```bash
-H "Authorization: Bearer $(gcloud auth application-default print-access-token)"
```

The direct Claude API example uses the same header but fills it with `$ANTHROPIC_API_KEY`.